**I assumed Claude for PowerPoint handles both proposals and RFP responses. Is that how it's split?**

Not quite. On Anthropic's Claude for sales page, the two documents go to two different products. Claude for PowerPoint builds the customer-ready proposal in your team's template, drawing on three inputs: the Gong transcript, the account brief and your pricing. The RFP response is drafted by Claude for Word, which works from your team's answer library and uses tracked changes so that the draft can be reviewed.